**Q: I saw a plugin called What If Explorer in the Claude marketplace. Is that one of Anthropic's own, and what is it for?**

What If Explorer is made by Lumin, not by Anthropic, although its entry in the Claude plugin marketplace carries the "Anthropic verified" label. The listing describes its purpose in one line: "Discover possibilities you haven't considered: what-if questions and niche assumptions grounded in real-world events." By that description, the plugin is meant to help a user find possibilities they have overlooked, and it does so through two things: what-if questions and niche assumptions. The listing describes that material as grounded in real-world events.